`decided_by` is the field in which Claude for Manufacturing's supplier-quote-request skill records who made a sourcing decision. It holds the name that the buyer gives, as given; the name is not verified and does not need to be. The skill tells Claude to ask for a name when none was supplied. A decision that goes against the recommendation is recorded without argument, with `follows_recommendation: false` and the buyer's reason if they gave one.